## Decision guide: memory stores with a self-hosted Managed Agents environment

Answer these questions before attaching memory stores to Claude Managed Agents sessions that run tools on your own infrastructure. The feature needs `EnvironmentWorker` from the Python, TypeScript or Go SDK and isn't offered on Claude Platform on AWS or Claude Models on Google Cloud (Anthropic managed).

**Is the host Linux or macOS?** Memory stores require POSIX, ideally with a case-sensitive filesystem. Run this before starting the worker:

```bash
sudo mkdir -p /mnt/memory && sudo chown "$USER" /mnt/memory
```

**Must running sessions see each other's writes almost at once?** Cloud sessions do. Self-hosted sync is interval-based, so a write becomes visible elsewhere once both sessions have synced, typically in well under a minute.

**Does the team depend on the Console, memory versions or redaction?** Self-hosting keeps all of them, because Anthropic's copy of the store is still the source of truth. Memory reads and writes continue to appear as normal tool events in the event stream.

**Will each session get its own container?** Then leave `ant beta:worker poll --on-work`, or the SDK poller, on the host. Build the image around an entrypoint that creates `EnvironmentWorker` and calls `handle_item()`, and don't use `ant beta:worker run` there. Wire signals to cancellation so a stopped container uploads its changes.

**Can the worker be stopped gently?** If one gets killed before teardown, its unsynced memory edits are gone, and the directory it left under `/mnt/memory/` has to be deleted before another session attaches that store.